**Q: Which headers does the Claude API's skill version delete call list, and do I have to send them?**

The Delete Skill Version endpoint, `DELETE /v1/skills/{skill_id}/versions/{version}`, lists two headers: `anthropic-version` and `anthropic-workspace-id`. Each one takes a string, and each one is optional. Authentication is separate from these two. A direct call to the Claude API that sets the first header looks like this:

```bash
curl https://api.anthropic.com/v1/skills/$SKILL_ID/versions/$VERSION \
    -X DELETE \
    -H 'anthropic-version: 2026-10-21' \
    -H "Authorization: Bearer $ANTHROPIC_API_KEY"
```

The `anthropic-workspace-id` header appears in the equivalent request on Claude Platform on AWS, where it carries the workspace ID.